A person without a technical background who follows Claude through a software-development solution may have no way to tell sound code or architecture choices from poor ones. Some participants in Anthropic's interviews with Claude Academy participants described exactly this, since evaluating output is difficult when the standard of quality is unfamiliar. Sixty-two participants named something that got in the way of checking Claude's work, and the most common answer was not a shortage of time. Anthropic's Education Report on how people check Claude's work identifies it as lack of subject matter expertise.